**Decision guide: choosing colors in Claude Code**

The `theme` setting selects the color theme for the Claude Code interface. You can set it in any settings file (user, project, local or managed) or through the **Theme** row in `/config`. Until you finish first-run setup the default is `"auto"`. Setup saves the theme you pick, and after that the default is `"dark"` whenever no value is set.

| What you want | Value for `theme` |
| :- | :- |
| A match for the terminal's light or dark background | `"auto"` |
| A fixed dark or light look | `"dark"` or `"light"` |
| Colorblind-friendly colors | `"dark-daltonized"` or `"light-daltonized"` |
| Only the colors in your terminal's ANSI palette | `"dark-ansi"` or `"light-ansi"` |
| A custom theme from `~/.claude/themes/` or a plugin | `"custom:<slug>"` or `"custom:<plugin-name>:<slug>"` |

Someone who works on a light background and wants colorblind-friendly colors would write:

```json
{
  "theme": "light-daltonized"
}
```

Code coloring has its own switch. Claude Code's built-in highlighter colors code by language in the diffs, code blocks and file previews that it shows in the terminal. If those colors clash with your terminal theme, or if they slow a screen reader, turn the highlighter off:

```json
{
  "syntaxHighlightingDisabled": true
}
```

The key is a Boolean that any settings file can hold. With `true`, diffs, code blocks and file previews appear as plain text. The default is `false`, which leaves highlighting on.